**Can I drop a note into a subagent's thread saying "I approve this" so the server lets its tool call through under `auto`?**

No. In a Claude Managed Agents multiagent session (beta), each agent works in its own session thread, and your client doesn't post messages in a subagent's thread. Having the primary thread's agent pass your approval along doesn't help, because the messages it sends a subagent aren't treated as your intent. The result is that nothing in a subagent's thread counts as your intent under the `auto` permission policy.

What can matter is your own `user.message` events. Those can lead the server to allow a call that it would otherwise deny. The word is "can": a `user.message` may change the outcome, but it doesn't guarantee an allow.